The Claude in Chrome side panel runs Claude Cowork on all paid plans: Pro, Max, Ultra, Team, and Enterprise. Enterprise has one extra condition, which is that an owner must enable both Claude in Chrome and Cowork in the cloud. To open the panel, click the Claude icon in the Chrome toolbar. A Cowork session starts directly, and the panel has no selector for switching between chat and Cowork.